`clear_at: "next_user_message"` marks a system message as turn-scoped. The feature is in beta and requires the `mid-conversation-system-clear-at-2026-08-21` header. For Claude Fable 5.2, a harness uses such a message to deliver a silence reminder, placed right after the latest tool results:

```text
The user hasn't heard from you in a while: say in a few words what you're doing, then continue.
```

Once sent, the reminder stays in `messages` unchanged on every later request. Deleting it or changing its wording counts as editing an earlier turn, and the thinking blocks that come after it become invalid.